Someone who wants to start with AuthKit but has no WorkOS account yet can still get a working environment provisioned first and claim it afterward. The command that does this is:

```
npx workos@latest install
```

This account-free path comes from the WorkOS plugin's listing in the Claude marketplace, which opens with the words "Set up WorkOS AuthKit with no account".